Zoom Rivet, Zoom's official API client library, differs from Zoom's OpenAPI specs in coverage, maintenance and type safety, according to the comparison in the OpenAPI reference of the Zoom plugin for Claude (anthropics/knowledge-work-plugins). Rivet covers the full API, is actively maintained and has built-in TypeScript types. The OpenAPI specs, by contrast, cover about 103 endpoints, are listed as deprecated (2018), and require code generation before they give any type safety.